Entries in `git.private_hostnames` identify which hosts from `git.allowed_hostnames` resolve to a private address on a self-hosted Claude Managed Agents server. They are written as bare hostnames: a host allowed as `git.example.com:8443` appears here as `git.example.com`, with the port left off. The setting has no environment variable and no default, so it's set in the YAML settings file. For a hostname that isn't on this list, the server connects only to the public addresses of that host.